**Risk detection automatically paused an agent that I created on our self-hosted Claude Managed Agents server. Can I undo that myself? I don't see "Unpause" in the console either.**

Only if you are an administrator. An automatic pause from risk detection can be lifted by an administrator alone, so if you lack that role you need to ask one.

In your server's console, the action goes by a different name: look for **Resume**, which is the console's term for unpausing. Lifting the pause may not last, because the next risk detection check can pause the same agent again.